"Remove one cluster or host" is the procedure for a Claude Enterprise MCP tunnel that another cluster or host will continue to serve. It is used in place of removing the whole tunnel, which is permanent. A second alternative exists for security incidents: when you suspect a compromise, follow "respond to a compromised MCP tunnel" instead of the normal removal steps.